**Spend limit increase request endpoints (Claude Platform Organization API)**

The spend limit increase request endpoints of the Claude Platform Organization API list, retrieve, approve and deny requests for a higher spend limit:

```
GET /v1/organizations/spend_limit_increase_requests
GET /v1/organizations/spend_limit_increase_requests/{spend_limit_increase_request_id}
POST /v1/organizations/spend_limit_increase_requests/{spend_limit_increase_request_id}/approve
POST /v1/organizations/spend_limit_increase_requests/{spend_limit_increase_request_id}/deny
```

The first line lists requests with the most recent first, and the second retrieves a single request by its ID. The two `POST` calls act on a request that is pending, one approving it and the other denying it.